# Postmortem: the credential that differed between two terminals

**Context.** Priya was prototyping on Claude Managed Agents (beta) through the Claude API with the Python SDK. The prerequisites are a Claude Console account, available by signing up or signing in at https://platform.claude.com/, and one authentication option. She ended up configuring two options and lost an hour working out why her terminals disagreed.

**Timeline.**

1. On Monday she created a Claude API key and ran this in terminal A:

   ```bash
   export ANTHROPIC_API_KEY="sk-ant-..."
   ```

   Her script needed no key-handling code, because the SDK reads that variable by itself, as does the `ant` command-line tool.
2. On Tuesday she opened terminal B, where the variable was absent. An `export` lasts for the current shell session only and does not carry over to new shells.
3. She installed `ant` and ran `ant auth login`. A browser opened. Since this was her first sign-in and she belongs to two organizations, she picked an organization and then a workspace. Someone with a single organization picks only the workspace.
4. Terminal B now used the signed-in credentials with no further setup. Terminal A, still open, did not.

**Cause.** The SDK and the CLI use the credentials from `ant auth login` automatically on one condition: `ANTHROPIC_API_KEY` must not be set. Monday's export was still in effect in terminal A.

**Resolution.** Priya closed terminal A and kept the CLI sign-in as her only option on the laptop. When a credential surprises her now, she first checks whether `ANTHROPIC_API_KEY` is set in that shell.